A tool call to a managed MCP server in Claude Desktop on 3P can run out of time while the user is still signing in or approving a consent step, because those seconds are charged to the call. The server cannot buy extra time by sending progress messages either. The limit at work is the `toolTimeoutSec` field of the server's `managedMcpServers` entry. For any server that prompts for sign-in, administrators should set it high enough to cover the user's time as well as the tool's work.

```json
"toolTimeoutSec": 900
```